# Troubleshooting: `404` When Fetching an Organization Webhook Endpoint (Claude API, beta)

**Symptom.** A call to `GET /v1/organizations/webhooks/{webhook_endpoint_id}` on the Claude API comes back with status `404`. This operation retrieves an organization webhook endpoint, meaning a webhook endpoint owned by the organization and not by one of its workspaces.

Two conditions unrelated to the ID itself produce this status, so check both.

**Cause 1: the beta header is absent.** Each request to the organization webhook endpoints API has to include `anthropic-beta: webhooks-2026-10-07`. Without it, the Claude API answers `404`, just as it would if the API did not exist at all. Inspect the headers that your client actually sent and look for that exact value.

**Cause 2: the feature is not on for your organization.** Anthropic switches organization webhook endpoints on one organization at a time. Before that happens for yours, requests return `404` even when the beta header is correct.

**Isolating the cause.** Send a request that is known to carry the header:

```bash
curl https://api.anthropic.com/v1/organizations/webhooks/$WEBHOOK_ENDPOINT_ID \
    -H 'anthropic-version: 2026-10-21' \
    -H 'anthropic-beta: webhooks-2026-10-07' \
    -H "Authorization: Bearer $ANTHROPIC_API_KEY"
```

If this curl command returns `200`, the feature is on for your organization, and the headers of the original request are the place to look. If it still returns `404`, the header is ruled out, and the next thing to confirm is whether Anthropic has enabled organization webhook endpoints for your organization.